Two engineers reviewing a Model Context Protocol (MCP) client disagree. One treats what a server declares about its capabilities as a binding promise, and the other treats it as advice. They want to know which community group to ask.

Two groups share the question. The MCP Security Interest Group lists "Capability declarations: hints or contracts" as a discussion topic handled jointly with the Tool Annotations Interest Group. The status is open and no champion is assigned, so the agenda records the question without an answer. The joint handling follows the groups' division of work: designing the annotation model belongs to the Tool Annotations Interest Group, and the Security Interest Group provides security requirements as input. The engineers can bring their case to `#security-ig` on the MCP Contributors Discord, which is open to anyone.